**Briefing for a head of compliance: Claude use cases and Anthropic's assurances**

*Purpose.* This note summarizes what Anthropic's Claude for legal adoption roadmap says about compliance and regulatory work and about the controls around it.

*Where Claude can help.* The roadmap lists five use cases for compliance and regulatory teams:

- Regulatory filing preparation and review
- Audit response and gap analysis
- Policy drafting and jurisdictional comparison
- AI governance and vendor review
- KYC/AML (know your customer / anti-money laundering) screening and escalation

*Certifications.* Anthropic holds ISO/IEC 42001:2023 certification for responsible AI management and is SOC 2 Type II audited. Further documentation is at trust.anthropic.com. The same site carries a current list of Anthropic's subprocessors, which is updated as the list changes.

*Use of data for training.* The roadmap's FAQ for CIOs says that inputs and outputs from Enterprise Plan accounts using Claude.ai (web and desktop chat) or Claude Cowork (the desktop application) are not used by Anthropic to train Claude's models.

*Firm-wide guardrails.* Plugins, skills, and connectors do not have to be installed by each user. Both Claude.ai and Claude Cowork allow them to be provisioned through marketplaces that administrators manage. The result, according to Anthropic, is one place where IT decides which workflows people can use and which approval steps must happen before output moves downstream.